**Q: Is `zoom-general` in the Zoom plugin flagged as not user-invocable? What triggers it?**

Yes. In the partner-built Zoom plugin of Anthropic's knowledge-work-plugins repository, the frontmatter (the metadata block at the top of `SKILL.md`) of the cross-product reference skill `zoom-general` sets `user-invocable: false`. The same block lists ten trigger phrases, which center on getting started, choosing between Zoom SDKs and APIs, scopes and the marketplace:

```yaml
user-invocable: false
triggers:
  - "zoom integration"
  - "getting started"
  - "which zoom sdk"
  - "zoom platform"
  - "choose zoom api"
  - "zoom scopes"
  - "marketplace"
  - "cross-product"
  - "apis vs mcp"
  - "api vs mcp"
```

The API-versus-MCP question appears in two spellings, plural and singular. The skill calls itself background reference and says to prefer the plugin's workflow skills first.